When Anthropic personnel access covered data, the feature that records it is Access Transparency. Teams preparing for Enterprise Frontier Safeguards, a beta offering on Claude Platform, should treat it as one-way, because no option lets them disable it once it has turned on. The Anthropic account team can say which organizations and workspaces already have it.